**`status: "running"` on a tool result (Claude Messages API)**

`status: "running"` on a `tool_result` block keeps the tool call open, so that later `user` messages can send more results for the same call. Three conditions apply. The call must be to a custom tool that the request defines. The model must have made the call directly, not from code execution. The request must also declare the `wait_20261101` tool. A result with `completed` or `failed` ends the call.

```json
{
  "type": "tool_result",
  "tool_use_id": "toolu_03",
  "content": "Build started",
  "status": "running"
}
```